# When to use `"drop_block"` and when to stop

`"drop_block"`, a value of `thinking.block_binding.prefix_mismatch_behavior` sent with the beta header `thinking-binding-controls-2026-08-01`, has the Claude API discard invalid thinking blocks on preserved-thinking models such as `claude-mythos-5-2`. It has two proper uses: keeping existing conversations going while they hold a change you are fixing, and a planned drop, such as one after your own summary. It should not stay on as cover for a change your code continues to make. Once the invalid blocks have left the history, you can stop sending it.